After a team retrospective, a scrum master holds a pile of sticky notes: "copy-pasted logic," "tests fail at random," "ancient libraries," "only Priya knows the release steps." She needs a small set of buckets so that similar complaints end up together.

The `tech-debt` skill in Anthropic's Engineering plugin (GitHub repository anthropics/knowledge-work-plugins) supplies six categories, and each comes with examples and an associated risk:

- Code debt risks bugs and slow development.
- Architecture debt risks scaling limits.
- Test debt risks regressions shipping.
- Dependency debt risks security vulnerabilities.
- Documentation debt risks onboarding pain.
- Infrastructure debt risks incidents and slow recovery.

Her notes map onto the skill's examples. Duplicated logic is code debt, flaky tests are test debt, outdated libraries are dependency debt, and tribal knowledge, meaning know-how held only in people's heads, is documentation debt.